**Once a Claude Managed Agents session exists, what can I still edit on it?**

UpdateSession, `POST /v1/sessions/{session_id}` in Claude Managed Agents (beta), covers three groups of fields.

The first is the session's `metadata` and `title`. The second is `agent.tools` and `agent.mcp_servers`, which override the agent's tools and MCP servers for that session only and require the session to be `idle`. The third is `budget`, the session's cost cap, which you can change or remove if the session was created with one. A changed cap must exceed the list cost already consumed.

`vault_ids` is not among the editable fields and is rejected on update. In the Python and TypeScript SDKs the method is `client.beta.sessions.update`, and in Go it is `client.Beta.Sessions.Update`.